# Briefing: server-side checks in the road trip planner

**Subject.** The road trip planner quickstart (anthropics/claude-quickstarts, `managed-agents/roadtrip-planner`) is a Next.js chat on a Claude Managed Agent session. Its API routes spend the server's credentials with no login, and those credentials can see every session in the workspace. The project's CLAUDE.md lists several checks as invariants that edits must preserve.

**The request gate.** `src/proxy.ts` stands in front of every `/api/*` route and applies two conditions. The `Host` header must be loopback or appear in `ALLOWED_HOSTS`, and `Origin` must match `Host`. A new route belongs under `/api/` so that it stays behind this gate.

**The session check.** The session cookie is browser input. Every route that takes it runs `ownedSession()`, defined in `src/lib/client.ts`, before making any other API call, and refuses the request when the function returns null. A new route that touches a session uses the same check.

**The model override check.** The header has a model picker. The `model` override is checked on the server against `src/lib/models.ts`, and the picker draws on that same list, so the two share one definition. What the picker displays is `session.agent.model` from the API response, never client state. An override has to be visible as the resolved snapshot, or, in the words of CLAUDE.md, "the demo proves nothing."

**Vendor keys.** Keys for outside APIs enter the vault, the credential store, through the heredocs in `agents/setup.sh` and nowhere else. They stay out of CLI flags, and out of YAML and agent files, which `ant apply` sends whole.